**Our chat UI streams Claude's replies, and the designer wants a little "older context was trimmed" badge. When in the stream do I learn whether trimming happened?**

You learn it near the end. When a Messages API response is streamed with context editing enabled (beta, header `context-management-2025-06-27`), the list of applied edits comes in the final `message_delta` event. That event carries `context_management.applied_edits` next to `delta`, which holds `stop_reason` and `stop_sequence`, and next to `usage`:

```json
{
  "type": "message_delta",
  "delta": {
    "stop_reason": "end_turn",
    "stop_sequence": null
  },
  "usage": {
    "output_tokens": 1024
  },
  "context_management": {
    "applied_edits": [
      // ...
    ]
  }
}
```

Note that `context_management` is a sibling of `delta`, not a field inside it. Plan for the badge to appear as the reply finishes, once that last `message_delta` has arrived.